**Q: We have lots of config flags, and I suspect some mix of them turns off a protection without anyone noticing. Can the Claude Security plugin find that?**

That is the job of the configuration interaction audit, the third stage of the attack surface analysis in the Claude Security plugin for Claude Code. It looks for combinations of options that silently switch off a security feature. Its findings give the exact options and values involved, so you can see which settings produce the problem together. The stage also proposes fixes in the form of patch files. Those patches have not been tested, and you apply them when you choose, after reading each one.